**Q: Not on Claude Enterprise. No Security posture events in our feed and a 404 from the results endpoint. Bug?**

It's expected behavior. Security posture, the claude.ai page that compares your Claude settings with Anthropic's recommended security controls, reaches the Compliance API only for organizations on Claude Enterprise. For an organization on any other plan, the Activity Feed records no Security posture activities, and the Security posture results endpoint answers 404. A Claude Console organization gets the same two outcomes.

Because the activities are not recorded for such an organization, changing your query won't surface them. Claude Enterprise isn't sufficient by itself either: Security posture must be available to the organization, and its parent organization must have the Compliance API enabled.